A solo developer ships one script for his Zoom App for book clubs. The same code should show a reading dashboard outside meetings and discussion tools inside them, so at startup it has to work out where it is running.

The app communication example in the Zoom plugin's zoom-apps-sdk skill, in Anthropic's knowledge-work-plugins repository, solves this with the object that `zoomSdk.config()` returns. The config call adds `'getRunningContext'` to the capabilities list, and the code compares `config.runningContext` with `'inMainClient'` or `'inMeeting'`:

```javascript
const config = await zoomSdk.config({
  capabilities: ['connect', 'postMessage', 'onConnect', 'onMessage', 'getRunningContext'],
  version: '0.16'
});

if (config.runningContext === 'inMainClient') {
  await zoomSdk.connect();
}

if (config.runningContext === 'inMeeting') {
  await zoomSdk.connect();
}
```

The value `inMainClient` marks the main client instance, meant for settings and dashboards, and `inMeeting` marks the meeting instance, meant for in-meeting features.